`rbac_group_status` is a field of type `BetaClaudeCodeRBACGroupStatus` on the Claude API's `BetaClaudeCodeRBACGroupManagedSettings` object, which describes an RBAC Group's Claude Code managed settings. It reports whether the group is still one of the organization's RBAC Groups. Its `type` is `active` when the group is, `deleted` when it is not, and `unknown` when the check cannot be made right now. The field appears in the beta Claude Code Managed Settings API, open to Claude Enterprise organizations only.